**When neither ready-made runner fits a ski resort's dispatch system**

A ski resort's developer wants the lift-maintenance agent's jobs to be picked up by code she controls from end to end. She has looked at the command-line tool and the language libraries and assumes that these are the only ways to go.

Self-hosted Claude Managed Agents, a beta feature (header `managed-agents-2026-04-01`), has a third option beside the `ant` CLI worker and the Python, TypeScript, and Go SDK workers. A developer can call the Environments Work endpoints directly and implement the worker, the process that claims work items from the queue. This route gives more control, and the worker must then do what the SDK workers do, such as acknowledging each item and sending heartbeats.

For the resort this is a preference. For anyone using Claude Models on Google Cloud (Anthropic managed), it is the prescribed path: implement your own worker instead of using the CLI or SDK worker.